Interpreting a quarter correctly depends on the company's fiscal year. A calendar-year company runs Q1=Jan-Mar, Q2=Apr-Jun, Q3=Jul-Sep and Q4=Oct-Dec, while others follow different patterns. The header of the earnings release often states the fiscal year, and a search for `[company] fiscal year calendar` is the fallback. Claude is told to do this once the latest quarter has been identified, under the workflow of the earnings-analysis skill in Anthropic's anthropics/financial-services repository.